# Troubleshooting: Claude's reply isn't what you wanted

These four common problems in chats with Claude can usually be fixed by changing the prompt.

**Symptom: the response is generic.**
Cause: the prompt gave too little context about your specific situation.
Fix: add details about your audience, your role or your constraints. "Write an email about the project delay" gives Claude little to work with. A stronger version reads: "Write an email to our enterprise client explaining that the software integration will be delayed by two weeks. They've been patient so far but this is the second delay. Keep it professional but apologetic."

**Symptom: the response is too long or too short.**
Cause: Claude is guessing at an appropriate length.
Fix: state the length. "Give me a two-paragraph summary" and "Keep this under 100 words" both set a limit, while "I need a comprehensive analysis—length isn't a concern" asks for depth.

**Symptom: the content is right but the format is wrong.**
Cause: Claude understood what you want but not how you want it presented.
Fix: show the format as well as naming it. Provide an example, or describe the structure explicitly, as in "Use bullet points with bold headers for each section."

**Symptom: the tone doesn't fit.**
Cause: Claude defaults to a helpful, professional voice, which may not match your needs.
Fix: describe the tone in plain language, for example "Make this more conversational" or "This should sound authoritative and formal." You can also supply a piece of writing in the style you want.